**knock-notification-best-practices**

knock-notification-best-practices is a skill in the Knock plugin for Claude, a plugin for building notifications with Knock. The plugin's listing in the claude.com marketplace describes the skill as comprehensive guidelines for designing, writing and implementing effective notification systems. Those guidelines extend across five channels: email, push, SMS, in-app and chat.